Omar administers a research lab's setup on Google Cloud (Anthropic managed) and needs to remove a superseded revision of a citation skill. He has his project name and workspace ID ready but can't work out which header should carry them.

Neither goes in a header on this platform. The Delete Skill Version request puts the project and the workspace in the URL and authenticates with a gcloud access token:

```bash
curl https://claude.googleapis.com/v1/projects/$ANTHROPIC_GOOGLE_CLOUD_PROJECT/locations/global/workspaces/$ANTHROPIC_GOOGLE_CLOUD_WORKSPACE_ID/invoke/v1/skills/$SKILL_ID/versions/$VERSION \
    -X DELETE \
    -H 'anthropic-version: 2026-10-21' \
    -H "Authorization: Bearer $(gcloud auth application-default print-access-token)"
```

The host is `claude.googleapis.com`, and the location segment is `global`. After `invoke` comes the usual Claude API path, `/v1/skills/$SKILL_ID/versions/$VERSION`. The shell runs `gcloud auth application-default print-access-token` inline and passes its output as the bearer token, so Omar only has to set the four variables in the URL.